You asked Claude Platform to remove an end customer's user profile and got an error back, so which errors call for another attempt? A server error does, and if the second attempt comes back `404`, the original request had already succeeded. A `400` needs reading first. The Claude API sends it while an unarchived workspace still has the profile attached, and its message can name a waiting period before the next try. These rules apply to `DELETE /v1/user_profiles/{id}`.